**When neither an open connection nor constant asking works**

An operations lead at a shipping company wants an agent to react to production incidents overnight. The agent runs on infrastructure that can't hold a connection to the remote MCP server for hours, and asking "anything new?" every few seconds seems wasteful.

Webhook delivery in the MCP Events extension (SEP-3415, created 2026-10-05, status Final) is designed for this. It targets remote MCP servers where the other two modes are impractical: push (`events/stream`, a long-lived connection) and poll (`events/poll`, repeated request/response). The client provides an `https` callback URL by calling `events/subscribe`, and the server POSTs signed events to that URL as they occur.

One check comes first. Delivery modes are advertised per event type and none is mandatory, so the lead should call `events/list` and confirm that the incident event type supports webhooks.